**Thinking with Resumable Messages: signature timing**

Thinking on the Claude API produces `thinking` blocks, and when Resumable Messages (beta header `resumption-2026-10-08`) is enabled, such a block can be incomplete when the turn pauses. The signature of a `thinking` block is delivered at one moment only, which is when the block completes. Until then the block is incomplete and has no signature attached.